A developer who calls `POST /v1/messages` over and over, runs tool calls in their own code, and keeps adding tool results to a history array has written an agent loop by hand. In the Python SDK the repeated call is `client.messages.create()`. Most of this code can be dropped by moving to infrastructure that Anthropic manages, and the beta product that provides it is Claude Managed Agents.